**Backlog triage: which Claude Enterprise admin requests the Admin API can handle**

A platform team sorted four requests for its Claude Enterprise (claude.ai) organization by whether code or organization settings should handle them.

**"Publish a weekly catalog of our custom roles." Accepted.** An organization-level key with `read:members` can read the organization's own catalog. `GET /v1/organizations/rbac_roles` lists roles, `GET /v1/organizations/rbac_roles/{rbac_role_id}` fetches one, and adding `/permissions` to that path returns what it grants. In the Python SDK:

```python
import anthropic

client = anthropic.Anthropic()
role_id = "rbac_role_01CdEfGhIjKlMnOpQrStUv"

roles = client.beta.organization.rbac_roles.list(limit=20)
role = client.beta.organization.rbac_roles.retrieve(role_id)
permissions = client.beta.organization.rbac_roles.permissions.list(role_id, limit=20)
```

**"Edit a role's permissions from a script." Declined.** Custom roles are read-only through the API. They are defined in claude.ai organization settings or provisioned by Anthropic.

**"Automate offboarding." Accepted, with two branches.** An email lookup supplies the member's `id` for `DELETE /v1/organizations/users/{user_id}`, which needs `write:members` and returns any seat to the pool. When the person never joined, the lookup has no member to return, so the script lists invites and withdraws the `pending` one.

**"Handle a lost laptop today, before we have a key." Routed to an owner.** After the person is signed out of the identity provider or disabled there, an owner uses **Sign out everywhere** on the Members page of organization settings. It stands in for the API lookup and for the beta sign-out request. If the laptop is that owner's own, the action is unavailable for their account, and they end their sessions from their account settings in claude.ai.